**Is there a cap on how much Claude can hold in one conversation? How big?**

Yes. A language model's context, meaning everything it has in the current conversation, has a maximum size. That limited space is called the context window, and it is measured in tokens.

When Claude Academy's tutorial on context was written, the flagship Claude models could hold up to a million tokens. For a sense of scale, that is about three copies of Moby-Dick. The figure describes the flagship models at that time, so don't assume it for every Claude model. People can still run out of room, partly because their own messages aren't the only thing filling the window.